Five interactive tools built by nonprofit and public interest organizations form part of a larger set of nine devoted to access to justice. Anthropic's changelog gives both numbers and refers to the tools as artifacts, a category that covers things like trackers and dashboards. All nine access-to-justice artifacts are held in the gallery that belongs to Claude for Legal.